Every Friday, engineering director Helena posts a poll in her department's chat asking who used Claude for coding that week. Half the team forgets to answer, and the spreadsheet she builds from the replies tells her little about how much the tool is actually being used.

Usage analytics are available for Claude Code, the Anthropic product that lets people use Claude in the terminal to write, review, and ship code. Because her question is about usage of Claude Code, this is the feature to turn to before she sends another survey. Helena can find the details in the Claude Help Center under the title "Claude Code usage analytics," one of the articles in the Claude Code collection.